**Q: Got a call with an account tomorrow and no time to rewatch old Grain recordings. Does Meeting Memory by Grain do briefings?**

It does, through a component called prep-me. As described in the Claude marketplace listing for Meeting Memory by Grain, prep-me prepares the user for an upcoming conversation using Grain meeting history. It is meant for when the user asks for prep or for a briefing, and the subject of that request can be a meeting, a person or an account. A briefing on the account that you are calling tomorrow fits that description, as would a briefing on the person you will be speaking with or on the meeting itself.